**Huge photos, long PDFs and uploads of any size**

Ines runs a garden-planning app where users upload full-resolution yard photos, seed catalogs as PDFs and planting spreadsheets. All of it goes straight into Claude API prompts, and one user pasted in a book's worth of notes.

Three measures fit. She should downscale images to what the task needs. For tables and PDFs, she should use the Files API plus code execution, so extraction and computation happen in a sandbox. When there is nothing to extract or compute, though, the sandbox only adds tokens: in the August 2026 Claude Cookbook cost-optimization guide, adding the code execution tool to a Sonnet medium-effort loop with no numeric work raised cost from about $0.050 to about $0.058 per task.

For unbounded user-supplied input such as those notes, token counting serves as an ingestion gate, measuring the input before it is let in.